Knowing that a Claude API loop misses its prompt cache leaves the question of which part of the request changed. On platforms with support, the API can answer that without any logged payloads. Every request carries a small object that points back to the prior response:

```json
{"diagnostics": {"previous_message_id": "<id of the previous response>"}}
```

The opening request has no predecessor and uses `previous_message_id: null`. The point of divergence comes back in the response's `diagnostics` object. The feature is called cache diagnostics and should be tried first; where a platform lacks it, the fallback is diffing payloads.